**`MAX_THINKING_TOKENS=0` in Claude Desktop**

`MAX_THINKING_TOKENS` set to `0` turns off extended thinking in Claude Desktop's Code tab. Extended thinking is on by default; it improves performance on complex reasoning tasks and uses additional tokens. Put the variable in a saved local environment or in the local environment editor. Thinking then turns off on the Anthropic API, but only for models that allow it, and Opus 5 also needs effort `high` or lower selected before the session starts.

```
MAX_THINKING_TOKENS=0
```